`CLAUDE_CODE_FILE_READ_MAX_OUTPUT_TOKENS` is the variable that changes the token limit on Claude Code's Read tool. Each Read call returns file content only up to that limit. For a text file that is larger, Claude reads it in pages, using the tool's `offset` and `limit` parameters to request one portion at a time.